**What remains untested after a skill looks unnecessary**

If a skill proves unneeded, the system that would be kept is the one lacking it, and that system has been scored only on the tasks of the skill's own domain. All other tasks also receive a different prompt once the skill is gone. Scoring them means a full eval run minus the skill, which costs more and falls outside any yes the person gave before. So the run is proposed, with an estimate, at the check-in that follows the fold. This rule is part of folding a subagent in Anthropic's single-agent-loop-kit.